Which membership examples to run against the Claude Admin API depends on the kind of organization. For a Claude Console organization, the standard Admin API examples for sending invites and for adding, changing and removing members apply, with `ANTHROPIC_AUTH_TOKEN` set to an access token and `ANTHROPIC_API_KEY` unset. A developer scripting the same onboarding or offboarding work for a Claude Enterprise organization skips those examples and turns to the separate samples on the User management page.